**Denying some Bash calls or removing Bash altogether**

A developer using the Claude Agent SDK might want Claude to keep the built-in `Bash` tool but be denied certain calls, or might want the tool gone. One option serves both aims. Writing a scoped rule, `"Bash(rm *)"`, keeps the tool visible to Claude and denies calls matching that pattern as written. Writing only the name, `"Bash"`, takes the tool out of Claude's context. Both entries go in `disallowed_tools` in Python or `disallowedTools` in TypeScript.

```python
from claude_agent_sdk import ClaudeAgentOptions

keep_but_limit = ClaudeAgentOptions(disallowed_tools=["Bash(rm *)"])
remove = ClaudeAgentOptions(disallowed_tools=["Bash"])
```